**`DownloadfilesfromDataRequest`**

`DownloadfilesfromDataRequest` is the operation ID of a `GET` call in the Data Requests tag of the Zoom Accounts API. It gets the download link for a data access request file, which is identified by the `fileId` path parameter:

```http
GET /data_requests/files/{fileId}/url
```

The path is relative to the base URL `https://api.zoom.us/v2`. The operation is listed in the Accounts reference file of the Zoom plugin's rest-api skill, in Anthropic's knowledge-work-plugins repository.